**Q: How is Claude supposed to report a protection that isn't in my contract at all? I'm new to the Small Business plugin and figured a review could only discuss the text on the page.**

The contract-review skill in Anthropic's Small Business plugin tells Claude to look beyond the clauses that are present. Any clause that is standard but absent is to be treated as a red flag and labeled explicitly "Missing." In the skill's gotchas file, the good example for a contract without a liability cap opens with "🔴 Missing: No liability cap." The bad example analyzes only the clauses that appear and never mentions the gap. The file spells out the consequence of that silence: "User signs thinking liability is limited. It isn't."